**Q: Easiest way to get git and cloud access working for Claude Code in a dev container: just mount `~/.ssh` and my credentials file from the host?**

Avoid that. Host secrets such as `~/.ssh` or cloud credential files should not be mounted into a dev container, the isolated Docker environment where Claude Code runs its commands. Prefer repository-scoped or short-lived tokens.

Mounting a secret makes it accessible inside the container, and the container is not immune to every attack. If Claude Code runs with `--dangerously-skip-permissions`, the container does not stop a malicious project from exfiltrating whatever is accessible in it. A token scoped to one repository, or one that expires quickly, limits what is exposed there.